Automation around OpenTelemetry API tracing on Claude Platform is not limited to creating, listing, updating and deleting destinations, because a destination can also be tested with a request. The same reference that specifies these calls covers requests for the workspaces of a destination too. They all belong to the telemetry destinations API, a beta API documented at `https://platform.claude.com/docs/en/api/beta/organization/telemetry_destinations.md`.